At a town hall streamed through Yusuf's web app, the moderator invites a resident to speak, but nothing appears on the resident's screen, so she stays muted and misses her turn.

The Zoom Video SDK for Web signals such an invitation with `host-ask-unmute-audio`. The event fires on the local user's side when the host asks that user to unmute. Its payload contains a `reason`, which is one of three strings: `'Unmute'`, `'Spotlight'` or `'Allow to talk'`.

```typescript
client.on('host-ask-unmute-audio', (payload: {
  reason: 'Unmute' | 'Spotlight' | 'Allow to talk';
}) => {});
```

Yusuf listens for this event and opens a prompt asking the resident to turn on her microphone. He varies the prompt's wording according to `payload.reason`, so the text fits each of the three cases.